Manual, `acceptEdits`, and `dontAsk` are Claude Code permission modes, and they treat two requests differently while Bash sandboxing is on. In Manual and `acceptEdits`, you're asked when a command tries to connect to a host you haven't allowed, and you're asked when an unsandboxed command needs approval. In `dontAsk`, the host is blocked and the unsandboxed command is denied. A denied domain, `strictAllowlist`, or managed `allowManagedDomainsOnly` can refuse a host before any mode sees it.